Chen is curating Model Context Protocol (MCP) servers for a coding club's resource page. He notices several independent weather servers that do nearly the same job, plus one that serves adult fiction, and he assumes these slipped past the moderators.

Neither case breaks the moderation policy of the official MCP Registry, currently in preview. The registry does not remove a server for doing the same thing as another server, and it does not remove servers that provide or contain adult content. Two nearby cases are removed, however. Submitting one identical server several times under different names is spam, and obscene content counts as illegal content. Since overlapping servers and adult material can legitimately stay listed, Chen has to choose among the weather servers and leave out the adult one on his own page.